**Did Notion drop its MCP tools in favor of a CLI for its Claude Managed Agents?**

No. Notion rolled out the Notion CLI alongside its MCP tools and describes the CLI as complementary to them. What the CLI adds is file-upload capability in Claude Managed Agents. To authenticate it, Notion uses environment variables in vaults, the Managed Agents feature that stores credentials securely. Notion says this approach let it roll out the CLI securely while meeting its security team's strict guidelines, because sensitive API tokens are never handed to agents.